A line that a platform flagged for discussion is distinguished from a recommendation in prep documents from Anthropic's `/pre-meeting` skill. If any line under Talking Points & Anticipated Questions carries a † mark, a note explains it; with no such mark there, the note is left off. In the Claude for Financial Advisors pre-meeting template, that note is the footnote "† flagged by [platform] for discussion; not a recommendation".